"Which header do I have to add to reach agents?" asks a new hire on a furniture-assembly assistant, after typing `ant agents retrieve` and wondering whether the name is even right. In Claude Platform's `ant` CLI, resources that are in beta carry a `beta:` prefix. Agents, sessions, deployments and environments are among them.

```bash
ant beta:agents retrieve --agent-id agent_01...
ant beta:sessions:events list --session-id session_01...
```

The answer to the header question is none. A command in the `beta:` namespace sends the `anthropic-beta` header that suits its resource without being told, so the two lines above need no header flag. A `--beta <header>` flag does exist, but its purpose is to override that default. The new hire would reach for it only in a case such as opting into a different schema version.